`extract_code_and_response`, the Python parsing function in the Claude Cookbook recipe "Using Haiku as a sub-agent" (March 13, 2024), hands back code only when a Claude response contains both `<code>` and `</code>`. The two positions come from `find`, which gives `-1` for a missing tag:

```python
def extract_code_and_response(response):
    start_tag = "<code>"
    end_tag = "</code>"
    start_index = response.find(start_tag)
    end_index = response.find(end_tag)
    if start_index != -1 and end_index != -1:
        code = response[start_index + len(start_tag) : end_index].strip()
        non_code_response = response[:start_index].strip()
        return code, non_code_response
    else:
        return None, response.strip()
```

If either tag is absent, the code value is `None` and the entire response, stripped of surrounding whitespace, becomes the non-code text.